A bakery chain's developer asked Claude to count the order files on a shop server and expected the Claude API to log in and do the counting. Nothing happened on the server, because Claude never executes shell commands on its own.

The bash tool on Claude Platform is a client tool, meaning the execution happens in the developer's code. Once the tool is listed in a request, a model such as `claude-opus-5-6` answers with a `tool_use` block, a part of the response that names the command it wants run. The bakery's application takes that command, executes it in a bash session it started and owns, and hands the output back to Claude inside a `tool_result` block. Claude chooses the command, and the application is the side that touches the machine.